**Q: Quick check on chat events in the Zoom Video SDK for Linux: the chat helper is the first argument each time, yes? What comes after it?**

Correct. `IZoomVideoSDKDelegate`, the SDK's event callback interface, has three chat callbacks, and all of them start with `IZoomVideoSDKChatHelper* pChatHelper`, the chat messaging helper. According to the Linux API reference in the partner-built Zoom plugin, `onChatNewMessageNotify` follows it with an `IZoomVideoSDKChatMessage*`. `onChatMsgDeleteNotification` adds two arguments, the message ID as `const zchar_t* msgID` and a `ZoomVideoSDKChatMessageDeleteType deleteBy`. `onChatPrivilegeChanged` adds a `ZoomVideoSDKChatPrivilegeType`.

```cpp
virtual void onChatNewMessageNotify(IZoomVideoSDKChatHelper* pChatHelper,
                                   IZoomVideoSDKChatMessage* messageItem) = 0;
virtual void onChatMsgDeleteNotification(IZoomVideoSDKChatHelper* pChatHelper,
                                        const zchar_t* msgID,
                                        ZoomVideoSDKChatMessageDeleteType deleteBy) = 0;
virtual void onChatPrivilegeChanged(IZoomVideoSDKChatHelper* pChatHelper,
                                   ZoomVideoSDKChatPrivilegeType privilege) = 0;
```